The Message Batches API (`/v1/messages/batches`), which processes Claude Messages requests asynchronously, is not eligible for zero data retention (ZDR). The reason lies in how it operates: asynchronous processing needs storage on the server side, so batch data is retained for up to 29 days after the batch is created.